A media company runs its infrastructure on Google's cloud and has no proxy in front of its models. Its cloud administrator wants a list of what to gather before connecting Claude in Word and PowerPoint.

She takes the `vertex` path in the Claude Office add-in's direct cloud setup, run through `/claude-for-msft-365-install:setup`. On this path the add-in calls Google Vertex AI directly, and the one thing to provision is a Google OAuth client. The add-in's `manifest.xml` carries four keys:

- `gcp_project_id`
- `gcp_region`
- `google_client_id`
- `google_client_secret`

The first two are prerequisites that the wizard confirms with the admin: the GCP project ID, and a region that has Claude model quota, typically `us-east5`. The client ID and secret come from the OAuth client once she has created it.